**Where a gateway browser sign-in from Claude Code is kept**

Before letting Claude Code use the browser in place of the Entra broker for a gateway or Amazon Bedrock proxy, an administrator should know that the resulting sign-in remains on each developer's computer. If Microsoft Entra returns a refresh token, that token is stored as well. Windows Credential Manager holds the sign-in on some Windows computers. Otherwise, on Windows and Linux, it sits without encryption in a file named `.credentials.json`.